A few hundred tokens is what most firings of a frequent status schedule cost in Anthropic's oncall-kit, because they stop after two reads and post nothing. The incident channel hears only about events, while routine updates land on a report page. The kit achieves this without a polling status service, which it leaves out on purpose. Instead, a deterministic cadence guard decides whether each firing proceeds to an event-gated compose step, an arrangement used by the kit's opt-in weather routine.